"Not found" is all that a garden-design app gets back when it tries to follow the agent that picks plants for a shady border. Its developer typed the URL from memory:

```
GET /v1/sessions/{session_id}/threads/{thread_id}/events/stream
```

A 404 on a stream URL in Claude Managed Agents (beta) calls for three checks.

1. **The path.** `/events/stream` exists only at the session level, so the URL above is not an endpoint. The valid forms are `/v1/sessions/{session_id}/events/stream` for the session and `/v1/sessions/{session_id}/threads/{thread_id}/stream` for one session thread.
2. **The IDs.** A wrong session ID or thread ID also produces a 404. `GET /v1/sessions/{session_id}/threads` lists the session's threads.
3. **The beta header.** A request with no managed-agents beta header at all gets a 404, since the thread endpoints don't exist without it. The header to send is `managed-agents-2026-04-01`.

Here the first check solves the problem: removing `/events` from the thread path corrects the URL.